Fatima is writing a timeline of how her company's list of proposed administrators evolved during its Centralized Management setup. She has dozens of events and has been guessing, from when each one happened, which events belong to the same draft of the list.

No guessing is needed with the Claude Compliance API. Each `parent_organization_centralized_management_setup_updated` activity from `GET /v1/compliance/activities` can carry `set_changed_at`, an optional date-time field that says when the proposed administrators last changed as of that event. Events that share the same value belong to the same version of the proposed administrators.

She can group the fetched activities by that value in Python:

```python
versions = {}
for activity in activities:
    versions.setdefault(activity.get("set_changed_at"), []).append(activity)
```

Because the field is optional and may be null, events without a value land under `None`, and Fatima should not treat that group as a version.